When a Claude Code plugin has to reach a hosted service or a cloud API that authenticates with OAuth, the matching Model Context Protocol (MCP) server type runs over HTTP transport. The mcp-integration skill in the plugin-dev plugin (anthropics/claude-plugins-official) assigns this role to SSE, or Server-Sent Events, in its quick reference table. A server entry selects it through the `type` field:

```json
{
  "type": "sse",
  "url": "https://mcp.example.com/sse"
}
```